A freelancer is quoting two clients for the same pet-adoption profile writer. One shelter will run it on Amazon Bedrock and the other on Claude Models on Google Cloud (Google managed). She was about to paste Anthropic's per-token table into both quotes.

Each quote needs the provider's own prices instead. Both platforms are partner-operated, which means that the cloud provider invoices the customer, and official Claude pricing for them is published here:

- Amazon Bedrock: aws.amazon.com/bedrock/pricing/
- Claude Models on Google Cloud (Google managed): cloud.google.com/vertex-ai/generative-ai/pricing#claude-models

She should also note the endpoint type in each quote. Starting with Claude Sonnet 4.5, Claude Haiku 4.5, and Claude Opus 4.5, regional and multi-region endpoints include a 10 percent premium over global endpoints.